**My loop lists Claude API user profiles filtered by `enforcement_status[]` and stops when a page comes back shorter than `limit`. Standard practice, yes?**

That stopping rule can miss profiles here. When you list user profiles with the `enforcement_status[]` filter, for example with `enforcement_status[]=restricted` and `enforcement_status[]=banned` to find restricted or banned profiles, a response might hold fewer profiles than `limit` before the list ends. It might even hold none at all.

Neither a short page nor an empty page signals the end. Keep requesting pages until `next_page` is `null`, and use that as your exit condition. The filter also requires that the `anthropic-beta` header not contain `user-profiles-2026-09-04` or an earlier user profiles beta, since such requests return a `400`.